**The terminal says it is using standard speed**

Midway through fixing a checkout bug, Samir notices Claude Code slowing down. His shop's account runs on Claude Models on Google Cloud (Anthropic managed), and the terminal shows this line:

```
Using standard speed on Opus 5.5 · fast mode wasn't available
```

Samir had turned on fast mode, the configuration that makes supported models up to 2.5x faster at a higher cost per token. The message means his session fell back to standard speed. He doesn't need to restart anything: running `/fast on` tries fast mode again.

The model name in the message matches the model in use, following the pattern `Using standard speed on <model> · fast mode wasn't available`. Interactive sessions on Google Cloud's Agent Platform show it too, when Agent Platform refuses fast mode and Claude Code falls back to standard speed. The same `/fast on` command retries there.